A contractor named Tomasz has just unpacked the Zoom Windows Meeting SDK and faces a folder full of header files. He needs to know which one describes microphone control and what he will find inside it.

The Zoom plugin's architecture guide, in the anthropics/knowledge-work-plugins repository, points to `SDK/x64/h/meeting_service_components/meeting_audio_interface.h`. That header defines two interfaces with different jobs. `IMeetingAudioCtrlEvent` is the event listener interface, which holds callbacks such as `onUserAudioStatusChange` that an application implements. `IMeetingAudioController` is the controller interface, which holds methods the application calls, such as `JoinVoip()` and `MuteAudio`.

Reading this file is the guide's first step for audio, because it shows which callbacks a listener has to implement and which control methods are available. In the guide's example listener, the include line uses the shorter path:

```cpp
#include <meeting_service_components/meeting_audio_interface.h>
```